**Q: Where do I paste AWS access keys so Claude apps gateway can call Amazon Bedrock?**

The AWS example doesn't put keys in the config at all. An upstream is the model backend the gateway forwards requests to, and the Bedrock entry in `gateway.yaml` has an empty auth object:

```yaml
upstreams:
  - provider: bedrock
    region: <your-region>
    auth: {}
```

Leaving `auth: {}` makes the gateway use the AWS default credential chain. That resolves to the task role when you run on ECS and to the IRSA role on EKS. Pick the same `region` as `$AWS_REGION`, because the IAM policy's ARNs are built from that variable and need to cover the region you call. This setup is a working example rather than a supported production deployment.